The customer-research skill in Anthropic's customer-support plugin sorts the places Claude may search into five tiers. Tier 1 is official internal sources, Tier 2 is organizational context, Tier 3 is team communications, Tier 4 is external sources, and Tier 5 is inferred or analogical sources. Claude is told to work through them systematically and to adapt the search to whichever tools are connected. The instruction on thoroughness reads: "Don't stop at the first result — cross-reference across sources."